A Claude Tag setting can come from the channel under another Slack workspace, and that level is identified by Slack's own identifiers. For the `enabled` setting they are a `channel_id` that begins with `C` or `G`, such as `C0456EFGH`, and a `workspace_id` that begins with `T`, such as `T0123ABCD`. The Anthropic Terraform provider (public beta) nests them in a `slack` block inside the `slack_grid_channel` level, which the `anthropic_beta_claude_tag_slack_channel` data source defines under `sources.enabled` and `sources.environment_id`.

```text
sources.enabled.slack_grid_channel.slack
sources.environment_id.slack_grid_channel.slack
```